A slow tool call on the Claude API can be answered immediately, with its result delivered afterward, through the async tools feature. On a model lacking that feature, including the `wait_20261101` tool in a request leads to a 400 error, and so does a `tool_result` block that carries `status: "running"`. Such a model is marked in the Models API with `supported` set to `false` under the capability named `async_tools`.